Except while an algorithm switch is under way, when ES256 and RS256 are both acceptable, a hand-written verifier for Sign in with Claude (beta) ID tokens allows exactly one signing algorithm and rejects the rest. To learn which one, open the app's **Settings** tab in the Claude Console. The token header's `alg` has to equal the **ID token signing algorithm** shown there.